# Memo: cost levers for two computer use workloads

Our team runs two desktop automation jobs on the Claude API. They use different versions of the computer use tool, so the levers differ.

**Job A: the `computer_20251124` tool.** Claude Opus 4.7, Claude Opus 4.6 and Claude Sonnet 4.6 support computer use only through this version, which needs a beta header. Anthropic's internal benchmarking suggests these `effort` values for it:

* Claude Opus 4.7 should default to `high`. Drop to `low` when the workload is high-throughput or cost-sensitive.
* Claude Sonnet 4.6 and Claude Opus 4.6 should default to `medium`, which has the best ratio of accuracy to cost. Stay away from `max`, because it spends more tokens and doesn't make UI tasks more accurate.
* On those two 4.6 models, switching thinking off is not the way to minimize output. `low` consumes fewer output tokens than disabled thinking, since fewer mistakes lead to fewer retries. That makes `low` a strong choice for a loop where cost matters.

**Job B: the `computer_toolset_20260801` toolset.** This job runs on Claude Opus 5.5, which on the Claude API accepts only the toolset. The effort figures above were measured for the earlier tool and its models. Here we use prompt caching. Adding `cache_control` to the toolset's entry in `tools` places a breakpoint at the toolset definition, and within the toolset declaration only the entry itself accepts it. Claude often issues several actions in one turn, called a batch action. A breakpoint set on any `tool_use` or `tool_result` block inside a batch takes effect where that batch ends.

**Shared request builder.** The two jobs can't share one `tools` array that lists both versions. A `computer_toolset_20260801` entry can't appear in a request that also declares `computer_20251124` or any other tool named `computer`, so the builder must pick one per model.